Marisa administers her company's Claude tooling and has been asked to remove one particular conversation entirely, including the spreadsheets a colleague attached to it. She wants a single call that takes out the conversation and everything hanging off it, rather than hunting for each piece separately.

The Claude API has a compliance endpoint for this called Delete chat: `DELETE /v1/compliance/apps/chats/{claude_chat_id}`. One request permanently removes the chat together with all of its associated messages and files, so the attachments go along with the conversation text.

The operation is destructive and cannot be undone. Once it succeeds, the chat, its messages and its files are gone for good. Before sending the request, Marisa should confirm that the `claude_chat_id` in the path is the conversation she means and that nobody still needs its contents.